**Q: I've been looking at the Contenta Converter plugin in the Claude marketplace, and I assumed its image part only swaps one file format for another. I also need watermarks on my photos. Am I out of luck?**

No, watermarking is covered. The Contenta Converter plugin includes a component called contenta-image-processing, and its description lists four operations: it converts, resizes, watermarks and tags images. It does this work with the Contenta Converter CLI, the command-line interface for Contenta Converter, whose command is `contenta`. Format conversion is therefore just one of its jobs, alongside changing image dimensions, adding watermarks and tagging. The plugin as a whole runs locally on a Windows PC and works on your own files.